**Reveal Tunnel Token and Rotate Tunnel Token**

Reveal Tunnel Token and Rotate Tunnel Token are the two token endpoints of the Claude Tunnels API. Both are POST requests to a path under a tunnel's ID, written `{tunnel_id}`:

```text
Reveal Tunnel Token  POST /v1/tunnels/{tunnel_id}/reveal_token
Rotate Tunnel Token  POST /v1/tunnels/{tunnel_id}/rotate_token
```

Each requires the `anthropic-beta: mcp-tunnels-2026-06-22` header. The Tunnels API is in research preview and may change without a deprecation period.